After seeing the `too_many_requests` error code (rate limit exceeded) from Claude's web search tool, a developer usually has two questions: what the organization's limit is, and how to get it raised. Both answers are in one place in the Claude Console. The current web search rate limit is displayed there, and a higher one is requested by contacting sales from there. That place is the Rate limits page, at https://platform.claude.com/spending/rate-limits.